**How `enforceAvailableModels` redirects Default in Claude Code**

With `enforceAvailableModels` on, Claude Code checks the default model for a member's account type against the `availableModels` allowlist. If the list excludes it, the Default option switches to the first listed model that the member can use. One exception applies: an excluded Opus 5.6 or Sonnet 5.6 default switches to version 5.5, provided the list permits it. The allowlist should keep at least one model that every member can use. Otherwise, under the default prefix matching, a member on Default can run a model outside the list.